**Mode and model actions in Claude Code's `Chat` context**

Claude Code provides these mode and model actions in the `Chat` keybinding context, which is the main chat input area:

- `chat:cycleMode` (Shift+Tab) cycles permission modes.
- `chat:modelPicker` (Meta+P) opens the model picker.
- `chat:fastMode` (Meta+O) toggles fast mode.
- `chat:thinkingToggle` (Meta+T) toggles extended thinking.
- `chat:workflowKeywordToggle` (Meta+W) dismisses or restores the `ultracode` keyword in the current prompt.

The keys in parentheses are the defaults.